`FamousNumber` illustrates a nested model in the Claude Ruby SDK's structured outputs, where classes define the JSON schema for Claude's response. It subclasses `Anthropic::BaseModel` and declares a required `Float` called `value` plus an optional `String` called `reason`, described with `doc:`. A second `Anthropic::BaseModel` subclass then uses `Anthropic::ArrayOf[FamousNumber]`, a typed array, as a field type.

```ruby
class FamousNumber < Anthropic::BaseModel
  required :value, Float
  optional :reason, String, doc: "why is this number mathematically significant?"
end

class Output < Anthropic::BaseModel
  required :numbers, Anthropic::ArrayOf[FamousNumber]
end
```